Flagged-session emails from risk detection on a self-hosted Claude Managed Agents server have one trigger: a daily check that finds new high-risk sessions. The server's `mail` settings matter at the moment of discovery. If a daily check found a session while the server had no `mail` settings, risk detection never emails about that session, even after you add the settings.